Integrating directly with an LLM provider's API was the approach that the Model Context Protocol specification revision 2026-07-28 recommended for MCP implementations moving off one of its deprecated features. That feature was Sampling. The revision placed Sampling in the Deprecated state, meaning it still works in full throughout the deprecation window but is due to be removed, and a newly built client or server should not add support for it.